Anthropic's May 21, 2026 article "How our partners are putting Opus to work for cybersecurity" sorts its partners' Claude Opus work into three areas. The first, testing offensively at scale, covers Wiz, Palo Alto Networks and CrowdStrike. The second, closing the gap between finding and fixing vulnerabilities, covers Accenture, TrendAI and Deloitte. The third, deploying governed AI into production, covers PwC.